**Q: I'm pretty new to all this and have never made an API request to Claude. Can I jump straight into "Introduction to Evals", or is there something to take first?**

Take Claude Platform 101 first. The prerequisite for the Claude Academy course "Introduction to Evals" is being able to call the Messages API and read the response. People who can already do both may skip Claude Platform 101, but since you have never made a request, you are not in that group yet. The skill is relevant throughout the course, because its lessons stick to prompts that run as a single call to the Messages API and its code calls the Claude API.